**Q: My understanding is that each workspace owns one telemetry destination and its spans go only there. Is that how Anthropic's OpenTelemetry destinations work?**

No, on both points. The documentation for the `anthropic_beta_telemetry_destination` data source in the Anthropic Terraform provider says that an OpenTelemetry destination belongs to an organization. Each destination then states which of that organization's workspaces it covers, and the data source reports this in its `workspaces` attribute.

Delivery is not limited to one target either. A workspace's spans go to every enabled destination that covers the workspace. If two enabled destinations both cover it, both receive its spans. The word "enabled" is a condition here: the destination's `state` attribute shows whether it receives deliveries.